An @claude mention, an issue assignment and an automation task with an explicit prompt are three different workflow contexts on GitHub. Users of anthropics/claude-code-action do not have to configure which execution mode applies, because the appropriate one is picked automatically from the context. The README of Claude Code Action calls this behavior intelligent mode detection.